Before anything is written in a deal cleanup, the user approves the findings one at a time or all at once. Each numbered finding carries three parts: the thing flagged, its evidence, and the action proposed. Evidence is cited as an email's subject plus date or a meeting's title plus date, and stage changes carry the label "flag only" in place of an action. This format is prescribed for Claude by the cleanup checklist of `crm-autopilot`, a skill in Anthropic's small-business plugin.